A separate identity for each agent, access restricted to the sources it needs, and log contents handled as untrusted input: these three safeguards are needed because an agent with broad read access holds a combination an attacker would value. That access covers source code, asset inventory, service ownership, network topology, change records and past incident reports, context that shows whether a logged event matters. Both the access and the safeguards are recommended in Michael Moore's December 2026 Anthropic article, "Seven security projects for defenders to start now."